**Q: Say I log the wrong thing to Levels while chatting with Claude. I figure I can fix it right there without switching apps. True?**

True. The Levels connector lets you edit or delete any Log from Claude, with Log being the term Levels uses for entries such as meals. Its editing abilities cover three other areas as well. You can answer check-ins, manage your saved foods and recipes, and add lab results, all from the chat. These actions apply to your own Levels data. A Coach who uses the connector can read data for Clients who have consented but can never change a Client's data.